# How REVIEW.md organizes code review for the Anthropic C# SDK

The GitHub repository anthropics/anthropic-sdk-csharp holds the official Anthropic SDK for C#. Its `REVIEW.md` file gives instructions to whoever reviews a pull request (PR), sorting findings into two lists: issues to report as Important, alongside functional bugs, and issues not to report. A generator writes most of the file. Rules for reviewing the repository's hand-written code go under the heading "This repository's own rules", and a change anywhere else in the file belongs in the generator.

Two Important items measure a PR against a written statement. A violation of the repository's `CLAUDE.md` is reported with the rule quoted. A new public name, parameter or option is reported when the PR description does not list it.

Several more items concern behavior and tests. A reviewer reports a behavior change that still applies with the PR's feature switched off, and a behavior change that has no test failing before it and passing after. Where logic exists more than once, a fix made to one copy is Important. So is a hand-written list of fields, variants or names that generated code also carries, when a missed member would cause a bug and there is no tripwire test. Code that fails on an enum member, union variant or field that the current version does not know is reported at the same level.

Comments have a rule of their own. One that restates the code is Important, and so is one that runs past three lines on a symbol that is not public.